**Q: I'm new to Zoom's Video SDK API and was about to type `/videosdk/report/operation_logs` for the operation logs report, since the other report paths use underscores. Have I got that right?**

No, that segment is written as one word. The listed endpoint is `GET /videosdk/report/operationlogs`, which gets the operation logs report and has the operation ID `vsdkReportOperationLogs`. Your guess follows the pattern of two neighboring report paths, which do contain an underscore:

```
GET /videosdk/report/operationlogs
GET /videosdk/report/cloud_recording
GET /videosdk/report/webhook_logs
```

These spellings come from `video-sdk-api.md` in the partner-built Zoom plugin for Claude (anthropics/knowledge-work-plugins), whose methods and paths are generated from the official Zoom API Hub `paths` object.